`output-300k-2026-03-24` is the beta header for extended batch output, and sending it does not raise Claude Sonnet 5.6's output limit. Every batch request to that model must keep `max_tokens` (`maxTokens` in Java and PHP, `MaxTokens` in C# and Go) at 128,000 or below. Work that needs more output than that has to be divided among several requests. Code coming from Claude Sonnet 5.5, Claude Sonnet 5, Claude Sonnet 4.6 or Claude Haiku 5.5 should be checked for this.